**Q: I'm building on the Claude Code SDK and want to show users how close they are to a rate limit. Is there anything typed for that?**

There are two types for it. Claude Code 2.1.45, released February 17, 2026, added `SDKRateLimitInfo` and `SDKRateLimitEvent` to the SDK. They enabled SDK consumers, meaning applications like yours, to receive rate limit status updates. Those updates included utilization, reset times and overage information. For your display, utilization speaks to how much of the limit is used, and the reset times tell users when it resets. Both type names are worth searching for exactly as written, and they date from the 2.1.45 release, so earlier versions won't have them.